At a ski resort, the operations app holds the ID of a staffing sheet that Claude created, and the shift lead wants a copy on the office machine. The Rust developer has the ID in a variable and needs bytes on disk.

The Files API handles this in the Anthropic Rust SDK with two chained steps. First, `client.files().download(file_id)` fetches the file by its ID. Second, `save_to(path)` writes the result to disk. Each step is asynchronous and can fail, so each one carries its own `.await?`:

```rust
client
    .files()
    .download(file_id)
    .await?
    .save_to(path)
    .await?;
```

The second step overwrites `path` if something is already there. For that reason the app should pick `path` itself, for example a dated name in its own folder, instead of using the downloaded file's own name.